# Troubleshooting: a Claude tool call has no output when the batch reply is due

**Situation.** Claude returned several `tool_use` blocks (requests to run tools) in one Claude API response, and your application lacks output for one of them. The rule that each call gets one `tool_result` in the next user message still holds, so omitting the call is the wrong fix. What to send depends on why the output is missing.

**Cause 1: you chose not to run the call.** A typical case is a batch executed in sequence where an earlier step failed. Answer the skipped call with an error result that names its ID in `tool_use_id` and briefly gives the reason:

```json
{
  "type": "tool_result",
  "tool_use_id": "toolu_02",
  "is_error": true,
  "content": "Not executed: the preceding write_file call failed."
}
```

**Cause 2: a computer use or browser use batch action failed partway.** A batch action is a turn with several member tool calls of the computer use tool or the browser use tool. Those calls have to run sequentially, in the order Claude listed them, and execution ends at the first failure. Don't compose your own explanation for the remaining calls: each of the two tools specifies the exact wording to return.

**Cause 3: a slow custom tool is still working.** The optional async tools feature addresses this. With it, the call's `tool_result` in the next user message can have `status: "running"`, and you deliver the output in later messages.

**Final check.** Compare the IDs of the `tool_use` blocks with the `tool_use_id` values in your reply. Each call should appear once, and all results should share one user message.